Syntax differs from one Anthropic SDK to the next. The beta managed-agents namespace, for instance, is written `client.beta.agents` in Python, `client.Beta.Agents` in Go and `$client->beta->agents` in PHP. To get the precise form for a given language, a developer should read runnable programs written for that SDK and avoid translating from another one. Every Anthropic SDK repository on GitHub ships such programs, and the directory that holds them is `examples/`.